Everything in the repository of a homeowners' association bylaws Q&A bot is checked with pytest. Asked to measure the quality of Claude's answers, a contractor starts sketching a separate evaluation service with its own conventions.

Far less is needed. An eval runner for a Claude app does five jobs:

1. Load the inputs.
2. Run the app against each one.
3. Grade each output.
4. Write per-case results to disk.
5. Print a summary line with the headline score and a confidence interval.

It can be a script, a test file or whatever fits the repo, and it should stay simple and follow the codebase's idiom. For the bylaws bot, where everything is pytest, the runner becomes a pytest test. In a project with a `scripts/` directory full of Click CLIs, it would be one more Click CLI.